**Finding pages versus reading a known URL in Claude Desktop on 3P**

Getting a ranked list of results for a query and reading one particular URL are separate jobs in Claude Desktop, and each has its own built-in tool. The ranked results come from Web Search, while the contents of a URL come from Web Fetch. An administrator of Claude Desktop on third-party (3P) looks in a different place for each one. The inference provider determines search. The administrator's egress allowlist determines fetch, unless the organization routes Web Fetch through its own MCP server, in which case fetch depends on that server.